**When an MCP client must abort an authorization flow over the issuer**

If the issuer named in an authorization response differs in any way from the issuer a Model Context Protocol (MCP) client expected for that request, the client has to consider the response invalid, refuse it and stop the authorization flow. To reach that decision, the client first works out which issuer it expects and then checks the incoming value against it for an exact match. This mandatory check of the `iss` parameter is defined in SEP-2468, a Final proposal dated 2026-03-25.